The lost-and-found desk at a railway station already logs items with short text prompts to Claude. Staff now want to photograph umbrellas and backpacks instead of typing, and the developer has spent an hour hunting for a separate picture method or an extra switch to turn on.

Anthropic's vision example for the Messages API uses neither. It makes the same Python SDK call as a text-only request, with the same three arguments: `model`, `max_tokens` and `messages`. The picture is simply a block inside the message content.

```python
import anthropic

message = anthropic.Anthropic().messages.create(
    model="claude-opus-5-6",
    max_tokens=1024,
    messages=[{
        "role": "user",
        "content": [
            {"type": "image", "source": {"type": "url", "url": "https://example.com/backpack.jpg"}},
            {"type": "text", "text": "Describe this item for the log."},
        ],
    }],
)
print(message)
```

For the desk's existing code, the edit is confined to `content`, which changes from a plain string to a list holding an image block and a text block.